Anthropic's article "Build responsive web layouts", published October 10, 2025, gives a mixed verdict on testing with real devices. Checking layouts on actual phones and tablets catches many real-world rendering issues, it says, but the process is time-consuming. Running every layout change across six or eight devices adds friction to the development cycle. Even then, the article notes, such testing can't catch every edge case across the hundreds of device and browser combinations that users actually have.